**Stopping unrequested refactors and comments from Claude**

Suppose Claude Opus 4.6 or Claude Opus 4.5, asked for a bug fix, also tidies nearby code and annotates functions it never changed. The prompt can rule this out. Tell Claude to add no features, refactors or "improvements" past the request, noting that a fix needs no surrounding cleanup and a simple feature needs no extra configurability. Also tell it to keep docstrings, comments and type annotations off unchanged code, commenting only where the logic isn't self-evident. These are the Scope and Documentation items of Anthropic's sample prompt against overengineering.